`MockTravelMerchant` in `api/mock_merchant.py` is the `MerchantBackend` of the ACME Travel example in anthropics/commerce-agents. It covers the stays in the occupancy fixture and sits over the same `MockTravel` backend that serves the storefront. Its `stage_promotion` is a nightly-rate move for a date window, applied as a rate override. Its `stage_price_update` moves the base rate, which is the catalog price. Analysis is turned off.